# Pull request: make per-session sandboxes ready for memory stores and traces

**Scope.** The spawn script and image for our self-hosted Claude Managed Agents environment (beta). Each sandbox runs the Go SDK worker's `HandleItem` on one already-claimed work item.

**Problem.** Sessions with a memory store attached were failing with `ErrSessionMemoryNoToken`, logged as `the work item carried no sessions token`. That error has two possible origins: memory on self-hosted is not enabled for the organization, or the spawn script isn't handing over the per-session `secret`. Ours was the second. The script forwarded the work, environment and session IDs and omitted the secret.

**Changes.**

1. The spawn script now forwards `ANTHROPIC_WORK_SECRET` into the sandbox.
2. The image creates the memory root and gives it to our worker account, `agentworker`. Without this step, the next failure would be `the worker host must make this mount path writable`.

```bash
mkdir -p /mnt/memory && chown agentworker /mnt/memory
```

3. The entrypoint registers an OpenTelemetry tracer provider, and the firewall lets the sandbox reach our tracing backend. The worker emits spans only when both are true.

**Notes for reviewers.** The tracer provider has to live in the worker's process. For tools that a self-hosted sandbox executes, the API emits no tool spans, and the SDK environment worker (Go here; Python and TypeScript do the same) is what creates them.

**Verification.** Start a session with a memory store. Expect no token or mount-path lines in the worker log, and expect one `anthropic.environment.work` span for the work item with its tool spans nested under it.